A parking garage supervisor sits down to check his electric vehicle chargers through Claude and finds that the tools he expected are not there. He installed the Monta plugin for Claude and wants to know how to get it connected. The plugin's `setup` skill addresses this. It connects Claude to the Monta API and then verifies that the connection works. Its description lists the moments it is meant for: when a user installs the Monta plugin, runs `/monta:setup`, asks how to get Monta API credentials, or finds Monta tools missing. His situation matches the last case. He makes sure he has a Client ID and Client Secret created in Monta Hub, which the plugin requires, and runs:

```
/monta:setup
```